**Fields of the `tool_use` content block**

A `tool_use` content block is the part of Claude's response that requests a tool call. In the Claude Cookbook Wolfram Alpha recipe, published April 3, 2024 for the Python `anthropic` SDK with `claude-haiku-5-5` as its model setting, the block has four fields. The `id` starts with `toolu_`, the `name` is the tool to run (`wolfram_alpha`, the recipe's Wolfram Alpha query tool), the `input` is an object of arguments, and the `type` is `'tool_use'`.

```
ContentBlockToolUse(id='toolu_011CkyJcwahqGaL513uFhdYJ', input={'search_query': 'square root of 1764'}, name='wolfram_alpha', type='tool_use')
```